Callers receiving HTTP 500 from an MCP tunnel on Claude Platform (research preview) is a reason to open the cloudflared logs. The line `No ingress rules were defined` there means cloudflared lacks a local target to which it can hand requests. The remedy is a pair of additions to the cloudflared service definition: `network_mode: "service:mcp-proxy"` and the `--url http://localhost:8080` flag.